**Q: Finance wants our Claude spend broken down by project. We pull the usage and cost reports with Go. Can the SDK split them that way?**

A: It can, starting with version 2.21.0 of the Anthropic Go SDK (anthropic-sdk-go), released on 2026-12-10. That version added filtering and grouping by claude.ai Project to the usage and cost reports, and also filtering and grouping by Project tag. Support for Project tags themselves was added to the Admin API in the same release. One unrelated change came with it: beta telemetry destinations gained `delivery_health.traces`. Since version 2.24.0 (2026-12-16), `last_error`, `last_error_at` and `last_success_at` are read under `delivery_health.traces` instead of directly under `delivery_health`.